Looking at Claude Opus 4.8's details, the developer of a debate-practice app finds a `true` and a `false` side by side in the part about reasoning. He wonders whether the record contradicts itself, or whether reasoning is switched off for this model.

It is consistent. The Claude Models API describes thinking on two levels: an overall flag, and a `types` object with one flag per thinking type. The JSON for `claude-opus-4-8` reads:

```json
"thinking": {"supported": true, "types": {"enabled": {"supported": false}, "adaptive": {"supported": true}}}
```

Claude Opus 4.8 therefore supports thinking, and specifically adaptive thinking, but not the thinking type named `enabled`. The word `enabled` is the name of a type here. The app should check the type it intends to use. In the Python SDK that check is `caps.thinking.types.adaptive.supported`, where `caps` is the model's `capabilities` object, which may be `None`.